`mount_path` is the key in a file resource entry that gives the path at which an uploaded file is mounted in a Claude Managed Agents session. It appears next to `type: "file"` and `file_id`, inside the `resources:` array passed to the Ruby SDK's `client.beta.sessions.create`. The file must already be uploaded, since `file_id` takes the ID returned by `client.beta.files.upload`.

```ruby
session = client.beta.sessions.create(
  agent: agent.id,
  environment_id: environment.id,
  async_tools: {type: "enabled"},
  resources: [
    {
      type: "file",
      file_id: file.id,
      mount_path: "/data.csv"
    }
  ]
)
```